`sub` and `email` are the two claims that a Claude Platform federation rule should match for a Google Cloud workload using Workload Identity Federation. A federation rule decides which identity tokens can be exchanged for a Claude API access token. In a Google-signed token, `email` holds the readable service account address and `sub` holds the service account's numeric unique ID. Google never reuses that ID, so a rule that pins `sub` stays protected if the account is deleted and a new one later takes the same email.